Actions denied in Claude Code auto mode without any safety verdict from the server can signal gateway interference. Two gateway behaviors cause this: truncating responses, and reshaping the check results so that Claude Code can't read them. In those cases the user sees these no-verdict denials rather than the notice about classifier request charges that says "this session isn't eligible."